**After setting up a Slack channel for Claude Tag through the API, how do I tell whether a setting like the model came from the channel or from somewhere higher up?**

Read the `sources` object. In the beta Claude Tag API, Set Up Slack Channel (`POST /v1/organizations/claude_tag/slack_channels`) returns a `BetaClaudeTagSlackChannel`, whose `settings` holds the values and whose `sources` says where each value comes from. For `enabled`, `environment_id`, `guest_policy`, `model` and `reply_mode`, the entry in `sources` is a single `BetaClaudeTagSettingSource` or null. That source names a settings level, such as the channel itself (`slack_channel`), a Slack workspace (`slack_workspace`) or the organization's Slack defaults (`slack_default`). To trace the model, compare `settings.model` with `sources.model`. The one entry with a different shape is `sources.instructions`, which is an array.